**I learn better from a structured course than from poking around. Is there anything like that for Claude Code, and somewhere to talk to other users?**

Both exist. Claude Academy, at academy.claude.com, offers free self-paced courses. One of them is Claude Code 101, which you can find at https://academy.claude.com/courses/claude-code-101, and other free courses are available on the same site. For the community side, join Anthropic's Discord server at https://www.anthropic.com/discord, which is the place to go for Claude Code tips and support.